**Q: The machine I want to add to my tunnel already has an MCP tunnel stack running from a folder called `mcp-tunnel`. Any harm in reusing that folder name?**

Yes, reusing it can damage the stack that is already there. When you add a Docker Compose host to a Claude Enterprise MCP tunnel, the standard commands create a deployment directory named `mcp-tunnel`. If a tunnel stack on that host already runs from a directory with that name, an install with the same name replaces the existing stack's containers, and it can overwrite that stack's files too.

Give the new install a different install name, and put that name wherever `mcp-tunnel` appears in the steps and commands. Check for an existing stack before creating the directory.